Out of habit, a novelist presses Cmd and the period key to tuck away the panel on the side of Claude Desktop before a long editing stretch. After an update, the keys do nothing, and he has gone back to reaching for the mouse.

That shortcut is gone, but another one does the same job. Claude Desktop v2.9939.2, released 2026-09-24, removed Cmd+. for showing and hiding the sidebar, along with its Windows and Linux form, Ctrl+. (Ctrl and period). Cmd+B still shows and hides the sidebar on his Mac. On the Windows PC that he uses when traveling, the equivalent is Ctrl+B, which is also the shortcut on Linux.